**Q: Our shared config sets `thinking: {type: "disabled"}` with effort at `high`. What has to change for Claude Fable 5.2?**

Delete the field. That combination is valid on Claude Opus 5, which permits disabling thinking at effort `high` or below. Claude Fable 5.2 always runs adaptive thinking, where the model determines when and how much to think, and it answers `thinking: {type: "disabled"}` with a 400 error whatever the effort level.

To keep token spend down, choose a lower effort level instead. Look again at `max_tokens` too. That limit covers thinking and response text together, so a value sized for the answer alone on a workload that never thought may now be too small.